**Code review question: a PR adds a `max_tokens: 0` cache warm-up to our Claude service. What should I check before approving?**

Pre-warming pays a prompt cache write early so that the next real request starts responding sooner. Approve it only if all three of these hold:

- **Users see first-request latency.** Chat, voice and other interactive products qualify, while background jobs don't.
- **The shared prefix is large.** A cold write has to be noticeably slow.
- **A moment exists before traffic arrives.** App startup, worker boot, post-deploy or the start of a scheduled window all work.

Two out of three isn't enough. A chat app with a tiny system prompt fails the second test, and a report generator that nobody waits on fails the first, however big its prompt is.